**Forced tool use in extended and adaptive thinking**

Forced tool use means that a Claude API request requires the model to call a tool. Its compatibility with thinking differs by mode. Combined with extended thinking (`thinking.type` set to `"enabled"` with `budget_tokens`), it returns an error. Combined with adaptive thinking (`thinking.type` set to `"adaptive"`), no single rule applies, because the behavior depends on which model the request calls.